**Q: Where exactly does TLS end in a Claude Enterprise MCP tunnel?**

At the proxy. TLS encrypts every request from Anthropic as far as `mcp-proxy`, the container in your network that decrypts the request and chooses a route. The tunnel client sits between those two points and passes along encrypted traffic.

The final hop, from the proxy to your Model Context Protocol (MCP) server, is governed by the route, which is the internal HTTP or HTTPS URL you configured for that server. With an `http://` URL, that hop carries no encryption, even though the connector URL, such as `https://docs.abc123.tunnel.anthropic.com/mcp`, begins with `https://`. Routes accept HTTPS URLs as well.